`proposed-detectors.md`, written by the fraud-detection skill in Anthropic's anthropics/healthcare repository, gives eight items for every deterministic detector proposal. They are the id, which is the next free dNN number; the scheme name; the SQL predicate; the citation; the exposure formula; the result of the false-positive sweep; a stub body for the `dNN-*.js` script; and an explanation of why the existing detectors D1-D22 don't cover the pattern.